**Where to find the steps for moving a C# project to SDK version 13**

A developer who wants to move a project to version 13 of Anthropic's software development kit (SDK) for C# will not find the procedure in the migration note inside the `anthropics/anthropic-sdk-csharp` repository. The note consists of a heading and one sentence that points elsewhere. For the actual upgrade instructions, the place to go is the Claude API docs, which host the migration guide that covers upgrading to version 13 of the Anthropic C# SDK.